**Is every batch error my own fault?**

*I've been assuming `errored` in Message Batch results always means I sent Claude something malformed. Am I right?*

Not always. In the Message Batches API, `errored` tells you that the request ran into an error and no message was created. Possible causes include invalid requests, which come from your input, and internal server errors, which don't. In either case you aren't billed for that request.

To learn which kind you have, read `result.error` on that request's entry in the results. It is set to the standard API error shape, with an error type that names the problem. An `invalid_request_error` means the request body must be fixed before re-sending, while a server error can be retried directly.